Step 3 of `marketing-monday`, the weekly growth briefing skill in Anthropic's Small Business plugin, is a competitor scan run inline with no connector required. It checks the owner's saved watchlist of competitors, or on the first run asks for three or four names and saves them. The scan covers public sources: each competitor's site and pricing pages, social and ad activity, job postings, and any press. HubSpot win-loss notes are added when HubSpot is connected.